**Briefing for a budget committee: is an API integration for project spend worth building?**

*The proposal.* Engineering wants to pull Claude usage and cost by claude.ai project and project tag from the Usage and Cost Analytics API. A project tag is a label, such as a cost code, that the organization attaches to a project.

*Eligibility.* The reports exist only for Claude Enterprise organizations, which includes ours. The capability is in beta, and its header is `analytics-usage-cost-2026-08-24`. A business unit working in a Claude Console organization would get its cost broken down by workspace from the same API.

*What the reports are suited to.*

- Billing project work back to a cost center, a client-matter number or some other code
- Seeing which projects cost the most
- Isolating the figures for a single project or a single code
- Feeding each project's usage and cost into our own systems

*What the committee would be charging.* Each cost row holds two figures. `list_amount` reflects list prices. `amount` reflects discounts but comes before any credits, and it is the one to use for department charges. Members should know in advance that `amount` might not match the invoice.

*When building is unnecessary.* If the committee only wants totals or a CSV file, the spend by project or tag page in claude.ai (claude.ai/admin-settings/usage/projects) provides them with no code, for the periods that the page offers.

*What this proposal doesn't cover.* One member asked about capping how much each person can spend. That job belongs to the Spend Limits API, which sets a spend limit on each member.

*Recommendation.* Approve the integration if the numbers must flow into the finance system or cover periods that the spend page lacks. Otherwise, start with the page.